**Q: I export last month's per-user Claude token usage on the 1st and treat it as final. A colleague reran it a few days later and got different figures. Who's right?**

Both exports were probably accurate when they ran, but the 1st is too early to call the month final. Data behind the legacy Claude Enterprise endpoint `GET /v1/organizations/analytics/user_usage_report` (scope `read:analytics`) is typically refreshed every 4 hours, and values can be revised as late events arrive and reconciliation runs. Revisions can continue until about 7 days after the end of the calendar month the usage falls in. Values for October 1, for example, can change until about November 7. Schedule the final monthly export after that window closes.